**Requesting access to workload authorization grants**

Workload authorization grants are part of agent identity in Claude Managed Agents, and Anthropic launched them in beta on the Claude API on December 8, 2026. With a grant, an agent calls an OAuth-protected MCP server as itself, and you store no secret. At launch, using them required an access request through https://claude.com/form/workload-authorization-grants.